The setup component, which provisions a tunnel's credentials when Anthropic's MCP tunnel Helm chart is used with programmatic access, can run more than once over a release's life. It runs again during upgrades and during token rotation. On those later runs it takes the tunnel ID already stored in the `mcp-tunnel` Secret and keeps using it, and it never creates a second tunnel. MCP tunnels on Claude Platform are in research preview.